Offering helpful tools to a wide audience while also limiting the harm they can cause is the balance Anthropic says it is working toward with Claude. Existing model safety work is one part of that effort. On top of it, Anthropic puts investment and experimentation into additional safety features, such as detection models and safety filters, which are meant to supplement the model-level work.